To stop Claude from taking an action in Slack, an admin should rely on access controls, because written guidance isn't enforced. Written guidance suits a different need: telling Claude in every session how a team works or where it files tickets. In Claude Tag that standing text is called custom instructions, and the **Slack**, workspace and channel scopes can each hold some. It comes before the conversation and tends to take priority in practice, which still doesn't make it a guardrail.